Network requirements for an MCP tunnel in Claude Enterprise cover three subjects: hostnames, ports, and forward proxy settings. An MCP tunnel is the connection through which Claude reaches an MCP server and, when OAuth sign-in needs it, a private authorization server. The Network requirements reference is the place to look up any of the three subjects. It is a separate topic from Configuration, which deals with the tunnel's proxy settings and chart values.